A trainer who has worked through the deck, facilitator guide, and learner workbook of Claude Academy's AI Fluency for pK-12 Train the Trainer kit may want to continue developing their personal practice. For that purpose they can go back to AI Fluency for pK-12 Educators, whenever they choose to.